**Q: What are my options for reading what happens in a Managed Agents session from Rust? Do I have to page through a list, or is there a stream?**

Both are available in the Anthropic Rust SDK, as beta methods on `client.beta().sessions().events()`:

```text
list(EventListParams)
  GET /v1/sessions/{session_id}/events
  -> Page<BetaManagedAgentsSessionEvent>
stream(EventStreamParams)
  GET /v1/sessions/{session_id}/events/stream
  -> EventStream<BetaManagedAgentsStreamSessionEvents>
```

Awaiting `list` returns a page of the session's events, and awaiting `stream` returns an event stream. Each method has its own endpoint and params type. The item types also differ: a page holds `BetaManagedAgentsSessionEvent` values, while the stream yields `BetaManagedAgentsStreamSessionEvents` values.